# Runbook: earlier reasoning is missing or rejected on Claude Fable 5.2 and Claude Mythos 5.2

Use this entry when a Claude API conversation involving either model fails, or succeeds without the reasoning stored in its replayed `thinking` blocks. With the beta header on, the `reason` on each `thinking_dropped` entry points to the cause.

**A 400 after the history changed.** These two models enforce the prefix check, which verifies that the conversation before a block is unchanged, on every account. Claude Fable 5.1 might have let the same edit pass, because a 400 there is possible but not certain. Leaving `prefix_mismatch_behavior` unset won't yield a `thinking_mismatch_allowed` record, since record-only mode doesn't exist here. Stop editing the history, or set `"drop_block"`.

**A 200 with `model_binding_mismatch`.** The request went to an earlier model, such as Claude Fable 5.1, Claude Opus 5.5 or a refusal-fallback model. No model released before Claude Fable 5.2 and Claude Mythos 5.2 reads their blocks. Setting `"error"` won't surface this as a failure; both modes return 200.

**A drop with `organization_binding_mismatch`.** The block came from an account that is neither the sender nor linked to it. Blocks from both models work only in the producing account or a linked one. The reason appears on the Claude API and, where offered, Google Cloud Vertex AI.

**A 200 that ignores a block from another account.** If the producing account is no longer in good standing, the API can leave its block out, and the model answers without that reasoning. Besides Claude Fable and Claude Mythos models, this applies to requests to Claude Opus 5, Claude Opus 5.6, Claude Opus 5.5, Claude Sonnet 5.6, Claude Sonnet 5.5 and Claude Haiku 5.5. The cause is the block's origin, so repairing history edits has no effect.